**Loading the Zoom Video SDK for Web from a CDN**

Two things can trip up an app that takes the Zoom Video SDK for Web from the CDN instead of NPM, according to the Zoom plugin's video-sdk/web skill. One is access: ad blockers and some networks may block the domain `source.zoom.us`, which calls for an allowlist entry or a permitted fallback strategy. The other is naming. Code that looks for `ZoomVideo` is using the wrong name for this build, since the CDN export is `WebVideoSDK.default`.